A Microsoft 365 administrator at a retail company manages devices that already have the operating system's identity broker. When staff connect to an internal server from Claude Desktop, sign-in opens in the web browser, and she would like it to go through the broker.

The **Sign-in flow** field on the managed MCP server controls this. Its default is **System browser**. The other choice, **OS identity broker (WAM / Company Portal)**, is for organizations whose devices have the OS identity broker.

The field isn't visible at first. On the **Connectors** page of the Enterprise Admin Console, she sets **OAuth** to **Bring your own client** and enters the Directory (tenant) ID of her single-tenant Microsoft Entra app in **Tenant ID**, which also requires **Scope**. **Sign-in flow** then appears, and she selects **OS identity broker (WAM / Company Portal)**.